# Design note: an internal client for removing Plugin installation settings

This note records the constraints on an admin tool that wraps Remove Plugin Installation Setting, the Claude Plugins API endpoint at `DELETE /v1/organizations/plugins/{plugin_id}/installation_settings/{target}`.

**Eligible organizations.** The tool is for Claude Enterprise organizations. The Plugins API is unavailable to Claude Platform (Claude Console) organizations and to organizations that have HIPAA readiness enabled, so the setup screen says so up front.

**Credential.** Setup asks for an Admin API key carrying the `write:plugins` scope, which is the credential the endpoint accepts. The client sends it as `Authorization: Bearer` followed by the key.

**Headers.** The client always sends `anthropic-version: 2026-10-21` and omits `anthropic-beta`. Both choices go together: `anthropic-beta: ce-plugins-2026-09-01` is optional, but any request lacking it has to carry `anthropic-version`. Including the beta header as well would be accepted.

**Throttling.** One limiter covers all of the tool's Plugins API writes, because the rate limit is shared. An organization gets 60 requests per minute across every Plugins API request that creates, changes, or deletes something. A limiter that counted only removals would miss the tool's other writes, and scripts elsewhere in the organization spend from the same 60.

**Error reporting.** The client handles the Claude API's general HTTP errors and also parses the body for `error.details.error_code`. For this endpoint that field can hold `sandbox_egress_restricted`, which comes with HTTP status 403. The tool shows the code next to the status so the operator sees which error occurred.